**How the wage-hour-qa Skill Ends an Answer**

The employment-legal plugin in Anthropic's claude-for-legal GitHub repository includes a skill called wage-hour-qa. A skill here is a set of instructions for Claude, and this one covers employment questions such as classification, overtime, meal and rest breaks, leave and final pay. Its instructions say how an answer should close as well as what it should contain.

Each answer is meant to end with a next-steps decision tree, a short set of options for what could happen now. Claude is told to build it according to the `## Outputs` section of the plugin's CLAUDE.md configuration file. The division of labor is stated in one sentence: "The tree is the output; the lawyer picks."

Five branches are supplied by default:

1. Draft the relevant document (written in the skill as "draft the X").
2. Escalate.
3. Get more facts.
4. Watch and wait.
5. Something else.

These defaults are described as "a starting point, not a lock-in." Claude is instructed to customize the options to whatever the skill has just produced, so the wording of the tree can differ from one answer to the next.

The same division governs borderline classification questions, such as whether a role is exempt from overtime when the duties test could go either way. The skill does not make that classification decision. Claude's part is to state the rule and flag that the call is close, and a human decides. In both the closing tree and the borderline case, Claude sets out the rule and the available options, and the choice stays with a person.